**Q: We run Claude Code on self-hosted runners. What's on our checklist for the auto mode change on February 16, 2027?**

There are two items. First, update the runners to Claude Code 2.1.345 or later. Second, remove this setting, which turns off auto mode's server-side checks, so that actions aren't blocked:

```
CLAUDE_CODE_AUTO_MODE_SERVER=0
```

Both steps come from Anthropic's deprecation notice of December 18, 2026, which announced that auto mode will require server-side safety checks starting February 16, 2027 and that client-side checks will stop working. Complete both before that date to keep using auto mode on the runners.